AWS credentials authenticate the example curl call that retrieves a Managed Agents session thread on Amazon Bedrock (beta, Claude API). The access key ID and secret access key, joined by a colon, go in `--user "$AWS_ACCESS_KEY_ID:$AWS_SECRET_ACCESS_KEY"`. The session token travels as `-H "x-amz-security-token: $AWS_SESSION_TOKEN"`. Signing is turned on with `--aws-sigv4 "aws:amz:$AWS_REGION:bedrock"`. Together these three options authenticate the Get Session Thread (Amazon Bedrock) request with AWS Signature Version 4.